A product manager for a language-exchange platform notices that complaints from Safari users cluster around three things: no way to hide a messy room, a share button that does nothing, and odd sound. The Zoom plugin's troubleshooting guide lists each of these for the Zoom Video SDK on Safari.

Virtual background is not supported on Safari, and blur is not available either, so an alternative is needed. Screen sharing on Safari requires macOS 15+, and the guide's suggestion otherwise is to use Chrome or Firefox. For some audio issues, the guide says to enable `patchJsMedia: true`. The browser itself must also be supported in the first place; the guide's checklist gives Safari 14+.